**We standardize on Claude Fable 5.2, with Sonnet 4.6 as a fallback. Which platforms should I rule out if we need keep-tail compaction on both?**

Rule out plain Amazon Bedrock and Microsoft Foundry (hosted on Azure). Neither lists those models for keep-tail compaction, the beta (`compact-2026-09-04`) that summarizes older turns and resends recent ones verbatim.

Claude Fable 5.2 and Claude Sonnet 4.6 share their availability with Claude Opus 5.6 and Claude Opus 4.6. All four are listed on five platforms: the Claude API, Amazon Bedrock (bedrock-runtime), Claude Platform on AWS, Claude Models on Google Cloud (Google managed) and Microsoft Foundry (hosted on Anthropic). If you choose bedrock-runtime, use the InvokeModel API and send the beta in the request body.